**Update Service Account Workspace Member and archived workspaces**

Update Service Account Workspace Member, the Claude API endpoint for changing a service account's role in a workspace, does not operate on archived workspaces. When the `workspace_id` path parameter in `POST /v1/organizations/workspaces/{workspace_id}/service_accounts/{service_account_id}` refers to a workspace that has been archived, the call returns HTTP status 400 instead of the 200 response with the updated membership.